# Change request: extend the ZDR lockdown on a Claude Platform on AWS workspace

**System.** An AWS IAM policy for a Claude Platform on AWS workspace that handles Zero Data Retention (ZDR) data.

**Current policy.**

```json
{
  "Version": "2012-10-17",
  "Statement": [
    {
      "Effect": "Deny",
      "Action": [
        "aws-external-anthropic:CreateBatchInference",
        "aws-external-anthropic:CreateFile"
      ],
      "Resource": "arn:aws:aws-external-anthropic:us-west-2:123456789012:workspace/wrkspc_01AbCdEf23GhIj"
    }
  ]
}
```

**Reason for the change.** The statement stops new batches and new file uploads, and it stops nothing else. Every other file or batch action is left undenied until it is named explicitly. This matters when the principal also holds `AnthropicInferenceAccess`, whose `Get*` and `List*` wildcards cover file contents and batch results. `GetFile` authorizes downloading file bytes, and `GetBatchInference` authorizes downloading batch results. The owners want the complete lockdown, which is meant for a workspace that must never hold files or batches.

**Proposed `Action` list.** The two existing entries stay, and seven are added:

```json
"Action": [
  "aws-external-anthropic:CreateBatchInference",
  "aws-external-anthropic:CreateFile",
  "aws-external-anthropic:GetFile",
  "aws-external-anthropic:ListFiles",
  "aws-external-anthropic:DeleteFile",
  "aws-external-anthropic:GetBatchInference",
  "aws-external-anthropic:ListBatchInferences",
  "aws-external-anthropic:CancelBatchInference",
  "aws-external-anthropic:DeleteBatchInference"
]
```

**Effect.** Getting, listing and deleting files become denied on this workspace. So do getting, listing, canceling and deleting batches. `CreateInference`, the action for synchronous calls to `POST /v1/messages`, is not in the list and is not blocked by this policy.

**Unchanged.** `Effect` remains `Deny`, and `Resource` remains the same workspace ARN. The policy still grants no permissions by itself, so the Allow policy attached beside it must stay in place.